**Q: My understanding is that hitting a rate limit in enterprise-search means Claude holds the whole answer until the limit clears. True?**

That isn't what the plugin specifies. For the rate-limited case, the search-strategy skill of the enterprise-search plugin in anthropics/knowledge-work-plugins gives Claude three instructions: note the limitation, return results from the other sources, and suggest retrying later. Sources here are the connected company tools, such as chat, email, cloud storage and the wiki. If the chat search were rate limited, for example, Claude would be expected to say so, present what the remaining tools found, and suggest that the user try again later.